A finance partner supporting a 300-person engineering department sees a slide that puts nearly fifty million dollars of yearly value on an AI coding tool. Before repeating it, he wants to know what is being counted and at what scale.

The number is an estimate from the IDC Business Value Solution Brief for Claude Code, a study sponsored by Anthropic. IDC estimated that the time saved with Claude Code was worth $49.6 million per organization per year in developer staff-time value, meaning the worth of the developers' freed time. The estimate was based on an average of 1,063 developers per organization across the four U.S. organizations studied, whose teams reported an average time saving of 46.7%. His department is much smaller than that average, so he should cite the 1,063-developer basis whenever he quotes the $49.6 million.